A non-lawyer who has screened an invention but has not yet engaged patent counsel needs somewhere to begin. One option is an IP referral service run by the professional regulator. In the US that means the state bar; in England & Wales, the SRA/Bar Standards Board; in Scotland, Northern Ireland, Ireland, Canada or Australia, the Law Society; and elsewhere, the jurisdiction's equivalent. The alternative is a contact taken from the practice profile that the plugin keeps. Either one fills the last line of the non-lawyer notice in `/invention-intake`, a skill of the ip-legal plugin in Anthropic's claude-for-legal GitHub repository.